`max_list_cost` on an existing Claude Managed Agents session budget (beta `managed-agents-2026-04-01`) can be updated downward just as it can be updated upward. The budget is the session's hard spend cap, and the one condition on a new value is that it be greater than the list cost consumed so far. This body, sent to `POST /v1/sessions/$SESSION_ID`, sets the cap to $25.00 in cents. It works as a reduction from a higher cap while consumption is still below $25.00:

```json
{ "budget": { "type": "limit", "max_list_cost": { "amount": "2500", "currency": "USD" } } }
```